A retired engineer starting a consulting practice has asked Claude for a portfolio page. He wonders what he will actually receive, whether he needs special software to view it, and how he would fix things if the projects appear in the wrong order.

Claude delivers the portfolio as an HTML artifact, a complete webpage that Claude builds in response to his request. The artifact includes his professional information, showcases for his projects, and design choices matched to his aesthetic preferences. He can open the page in any browser to see how it looks. Changes are made by asking: if he wants to adjust the colors, change the project order, or modify any of the text, he tells Claude what he would like to be different, for example moving his bridge inspection project to the top.